**`sudo apt remove claude-desktop`**

This command uninstalls the Claude desktop app from Linux, where the app is in beta:

```bash
sudo apt remove claude-desktop
```

Removing the package also deletes the apt repository entry and the signing key that the package itself registered. A repository entry that you added yourself during installation needs a separate step:

```bash
sudo rm /etc/apt/sources.list.d/claude-desktop.list
```